Oksana is a payments engineer who worries that an authorization approved on Monday could be presented again on Friday. To catch the repeat, the system needs a trace of the first approval.

The Claude Cookbook's fraud-review agent on Claude Managed Agents and MongoDB Atlas stores that trace as an AP2 receipt. The transactions can carry AP2 mandates, which are checkout and payment JWTs. When the `record_decision` tool approves a transaction, its host-side Python handler loads the record as `txn_doc` and runs this code:

```python
if txn_doc and txn_doc.get("mandate_id"):
    checkout_hash = hashlib.sha256(txn_doc["checkout_mandate_jwt"].encode()).hexdigest()
    store_mandate_receipt(
        db, txn_doc["mandate_id"], txn_doc["agent_pk"], checkout_hash, "approve"
    )
```

The handler computes the SHA-256 hash of `checkout_mandate_jwt` and passes `mandate_id`, `agent_pk`, that hash and "approve" to the cookbook's `store_mandate_receipt` helper. The stored receipt later powers double-spend detection. This step writes no receipt for a rejection or for an approval without a `mandate_id`.